A platform engineer is writing a script that records every Claude Code turn that ends in an API error, and he wants to know what data the script gets to work with.

Claude Code's `StopFailure` hook event, which fires when an API error ends a turn, passes JSON to the handler, on stdin for a command hook. Besides the common input fields, it carries three of its own. `error` is the error type, and it is the value that the hook's matcher filters on. `error_details` gives additional details when they are available. `last_assistant_message` is the third. An excerpt of a rate-limit input:

```json
{
  "hook_event_name": "StopFailure",
  "error": "rate_limit",
  "error_details": "429 Too Many Requests",
  "last_assistant_message": "API Error: Rate limit reached"
}
```

Both `error_details` and `last_assistant_message` are optional, so his script must cope when either one is missing.